**Q: got `Couldn't finish removing your saved GitLab` from Claude Code. now what?**

Revoke the tokens by hand. Claude Code shows a message starting with `Couldn't finish removing your saved GitLab` when it couldn't complete the removal, and the recovery step is to go to the service that issued each token and revoke it there. Every token gets revoked at its own issuing service, so if more than one is involved, work through them one at a time. The step is identical in the Claude Code CLI, the Desktop app and cloud sessions, which all wrap the same Claude Code CLI.